An agent loop that appends pending tool changes after every response needs one check first: was the assistant turn paused? The spot directly after a paused assistant turn cannot hold a tool change on the Claude API, whether the `role: "system"` message adds a tool or withdraws one. Teams moving from `mid-conversation-tool-changes-2026-07-01` can keep their existing placement logic, since this restriction and the other placement rules apply unchanged to the `inline-tools-2026-09-15` beta.